**Q: I understood every slow MCP call in Claude Code goes to the background after two minutes, but my `claude -p` script just sits there waiting. What am I missing?**

Automatic backgrounding has exceptions, and non-interactive mode (`claude -p`) is one of them. Claude Code doesn't move these MCP tool calls to a background task:

- Calls in non-interactive mode, unless `CLAUDE_AUTO_BACKGROUND_TASKS` is set to `1`
- Calls from subagents, except an MCP task in the cloud
- Calls to IDE servers
- Calls with an open elicitation dialog (a server's request for your input), until you close it

For your script, set `CLAUDE_AUTO_BACKGROUND_TASKS` to `1` in the environment before starting the `claude -p` run.